The Post-hoc Analyzer agent in the skill-creator plugin determines what held back the skill that lost a blind comparison. It considers whether ambiguous instructions led to suboptimal choices and whether missing tools or scripts forced workarounds. It also considers gaps in edge case coverage and poor error handling that caused failures. This is step 6 of its process, titled "Identify Loser Weaknesses".